**Q: We already have an article on this topic but it's not quite right anymore. When does /kb-article say to edit what's there instead of writing another one?**

The `/kb-article` skill in Anthropic's customer-support plugin, which drafts knowledge base articles from resolved issues and common questions, names four situations that call for updating an existing article. The first is that the product changed and the steps need refreshing. The second is that the article is mostly right but is missing a detail. The third is feedback indicating that customers are confused by a specific section. The fourth is that a better workaround or solution was found. In each of these cases the skill has the existing article revised rather than a new one created.